The dashboard of a marketing agency lists every deliverable handed to an agent: a landing page draft, a campaign brief, a slide outline. Its developer has been making up row IDs and stamping each row with the local clock at send time.

Claude Managed Agents (beta, header `managed-agents-2026-04-01`) supplies both values. Each deliverable is sent as a `user.define_outcome` event, which carries a `description`, a required `rubric` and an optional `max_iterations`. The platform echoes that event back with two more fields, `outcome_id` and `processed_at`.

The dashboard can store `outcome_id` as the platform's identifier for the outcome and display `processed_at` beside it. The developer sends neither field; they arrive on the echoed event. A session's events are read in the Python and TypeScript SDKs with `client.beta.sessions.events.list` or `client.beta.sessions.events.stream`.